`anthropic_beta_claude_tag_bundle` is a data source in the Anthropic Terraform provider, the public beta provider that manages an Anthropic organization and Claude Managed Agents resources as code. It looks up one Claude Tag Bundle, a named set of access that Claude can use in a Slack channel or Slack workspace, by the Bundle's identifier. The provider that ships it is installed from the Terraform Registry under this source address:

```hcl
source = "anthropics/anthropic"
```